**I got paging working on one Zoom REST API endpoint with `next_page_token`. I assume I can reuse that exact loop for every other endpoint, right?**

No, that assumption will not hold everywhere. The REST API troubleshooting guide (`common-issues.md`) in the Zoom plugin, part of Anthropic's knowledge-work-plugins GitHub repository, says that Zoom endpoints do not share one pagination style. Pagination here means fetching a long list of results in several smaller requests, and the guide names two ways of doing it:

- Some endpoints use `next_page_token`.
- Others use `page_number` together with `page_size`.

A loop built only around `next_page_token` therefore fits the first group of endpoints. Check which of the two styles an endpoint uses before you reuse your paging code on it.